A conservatory student has just taken on her first private pupil, an adult who keeps stumbling through the same passage of a piece he chose himself. She has an hour with him on Saturday and no clear idea how to fill it, or what to ask him to do over the following days.

The `piano-lesson-plan` skill in the Sight Reading plugin for Claude plans a piano lesson and the week's practice for a student, and it does so for any piece. That covers the music her pupil picked. She has more than one way to supply what it works from. She can describe the student and the problems in her own words, such as where he stumbles. She can also attach the score, either as a MusicXML file or as a PDF. The result covers both the lesson and his practice for the week.